**`allowedTools` and `permissionMode: "acceptEdits"`**

`allowedTools` is a Claude Agent SDK option that pre-approves the tools named in its list, for example `Read` and `Glob`. `permissionMode` set to `"acceptEdits"` auto-approves file edits. Those are the TypeScript spellings. Python's `ClaudeAgentOptions` names the same settings `allowed_tools` and `permission_mode`. Both are passed to `query` within its `options`.

```python
# Python
options = ClaudeAgentOptions(
    allowed_tools=["Read", "Glob"],
    permission_mode="acceptEdits",
)
```

```typescript
// TypeScript, inside the object passed to query
options: {
  allowedTools: ["Read", "Glob"],
  permissionMode: "acceptEdits"
}
```